Someone browsing the Claude marketplace on claude.com for business-to-business (B2B) data and analytics will find an entry with the tagline "AI-powered B2B data intelligence & analytics." That tagline belongs to a plugin that connects Claude to data about companies, including their technology use and spending. The plugin comes from HG Insights, and it is listed under the name Phoenix by HG Insights.